**Resetting for another new-user run after launch**

Three cleanup actions make you a newcomer again: log out of your product, delete the test account there, and remove the connector from Claude. You then hold what the run requires, assuming the Claude account is on Free, Pro, Max, or Ultra. Add the connector from the listing, choose **Continue with Claude**, and expect the pages that the connector's test page led to. If the run fails, have Anthropic support turn the dialog box off until the cause is fixed. This is the listing test for sign-up from your connector (beta).